**Claude won't start on the database machine**

Sergei's team updated Claude Desktop, and afterwards Claude stopped starting on one Linux server tuned for a database, although it starts on the others. He remembers tightening memory settings on that machine.

In an SSH remote session, Claude Desktop runs a remote server and the Claude Code engine on the host. With Claude Desktop 18.57950.2 or later, Claude Code may fail to start on a Linux host where `vm.overcommit_memory` is `2`, or at some `ulimit -d` values under 7 GB. Sergei should check both values on the server, reading `ulimit -d` as the SSH user. The same Claude Desktop versions also require a stack limit of at least 540 KB on Linux and macOS hosts, so he checks that too.